**Shortening a slow Claude Code cloud setup script**

To get a Claude Code cloud setup script under the roughly five minutes allowed for building the environment cache, stop spending time on waiting. A retry loop that stalls still consumes the budget, so delete long retry sleeps. Installs that don't depend on each other needn't run in sequence: end each with `&` and close with one `wait`, as in this example with placeholder names.

```bash
./install-tools.sh &
./install-libraries.sh &
wait
```